**How to review and pay a usage invoice on a sales-assisted Claude Enterprise plan**

Sales-assisted Claude Enterprise plans bill usage monthly in arrears, meaning after the consumption has occurred. Each monthly invoice reflects what your organization actually consumed during that billing period. These steps cover checking one and paying it.

1. **Find the email.** Every invoice goes to your organization's billing contact with a secure payment link. That includes the seat invoice as well as each monthly usage invoice.
2. **Open the breakdown.** Go to Organization settings > Billing. If the usage invoice has "View detail" beside it, click it to see usage by product and by model.
3. **Save a copy.** The usage detail can be downloaded as a PDF or as a CSV.
4. **Check the rate.** Usage is normally billed at standard API rates. If your organization has the US-only inference setting turned on, Claude Opus 4.6, Claude Sonnet 4.6 and later models are billed at 1.1x those rates. For example, Claude Sonnet 4.6 usage worth $1,000 at standard rates would come to $1,100. Self-serve plans with the setting on pay the same multiplier.
5. **Read the payment terms.** They are shown on the invoice itself.
6. **Pay through the link.** Do not assume that a saved card will be charged, because sales-assisted invoices aren't charged to one automatically. To have future invoices charged to a card automatically, contact your Anthropic account manager.

Questions about a usage invoice also go to your account manager.